**Our pilot is over and we have the final numbers. Isn't a post-mortem basically just reporting those?**

Anthropic's "Enterprise AI Transformation Guide for Life Sciences" asks for more. It advises looking past the headline numbers to the moments when users found unexpected value, the friction that emerged in practice, and the workarounds teams invented when the tool didn't quite fit their workflow. The guide says these anecdotes are often more informative than the metrics. On the technical side, probe system reliability, integration snags, data-quality surprises and infrastructure needs that appeared only under real conditions. Then investigate adoption: why some teams embraced the tool while others quietly resisted, and what practical barriers got in the way.